**Q: Does the diagnostic slash command example in plugin-dev only report the OS and shell, or does it test for actual causes of failure?**

It tests for them as well. After listing the environment, the diagnostic command in the command-development skill's marketplace-considerations reference (plugin-dev plugin, anthropics/claude-plugins-official) checks three common issues:

```markdown
Checking common issues:
- Git repository: $(git rev-parse --git-dir 2>&1)
- Write permissions: $(test -w . && echo "OK" || echo "DENIED")
- Required files: $(test -f config.yml && echo "Found" || echo "Missing")
```

The first line uses `git rev-parse --git-dir 2>&1` to check for a Git repository. The second tests whether the current directory is writable and prints OK or DENIED. The third looks for a required file, `config.yml` in this example, and prints Found or Missing. Users are asked to include these results when seeking support.